**I'm on support duty with a user's `sub` and Console access but no refresh token. How do I cut their link to our Claude OAuth app?**

You can do it by connection ID. Signing in with Claude is in beta, and the link you're ending is called a sign-in connection. With the Admin role, open your app in the Claude Console, then:

1. On the **User events** tab, locate the user's `sub` (from their ID token claims) and copy their most recent **Connection ID**.
2. Switch to the **Overview** tab and find the row with that ID.
3. Choose **Unlink** from the row's menu and confirm.

Check the ID carefully, because an unlink can't be undone. If you can't find the ID, ask the user to unlink your app on claude.ai.